**Design Note: Assumptions for a Compliance API Transcript Exporter**

This exporter copies session transcripts from the Compliance API into our own store. Local sessions run on users' machines or in Claude add-ins, and remote sessions run in the cloud. The design rests on five platform behaviors.

**Export ahead of deletion.** Once a remote session is deleted, a user removes chat content in claude.ai, a retention policy expires content, or content is deleted through the Compliance API, the API offers no recovery. The exporter runs on a schedule so that copies exist beforehand.

**Treat scheduled-task sessions as short-lived.** Removing a scheduled task removes the sessions its runs started. We get no signal from the Activity Feed, the API's event log, because it does not record task creation, edits, or deletion. We also cannot enumerate tasks, since no endpoint lists Cowork scheduled tasks or Claude Code cloud scheduled tasks.

**Respect retention-specific coverage.** Where HIPAA readiness is enabled, local session data covers just Cowork and Claude Code and lasts 30 days, so the export interval for such an organization must be shorter than that. Sessions with zero data retention in effect never appear and are not counted as export failures.

**Handle 503 separately from an empty transcript.** With customer-managed encryption keys, local transcripts are delivered as usual. If the key is unusable, sessions are still listed with their metadata, while the messages endpoint returns 503 Service Unavailable. The exporter marks these sessions as not yet exported.

**Keep the schema to what exists.** Neither local nor remote transcripts contain thinking blocks or tool definitions, so the store has no columns for them.